**Why the bucket and grants are still in your project**

An administrator cleans up a customer-owned storage entry for Enterprise Frontier Safeguards (beta), opens the Google Cloud project, and finds the Cloud Storage bucket and Anthropic's grants still there. This is the expected result. The cleanup took away only the record that Anthropic keeps of the bucket. The outcome is identical whether the administrator picked **Delete** on a storage destination in the Claude Console or sent the Admin API's delete request for the External Storage.